**Clay in the Claude Marketplace**

Clay is one of the partner listings in the Claude marketplace on claude.com, where it appears under the tagline "Find prospects. Research accounts. Personalize outreach." Prospecting, in sales work, means identifying the companies and people who might become customers and learning enough about them to make contact. The listing presents Clay as a way to do that work inside Claude: a user can run deep research on companies and contacts without leaving the conversation.

According to the listing, three kinds of Clay resources sit behind this: its contact databases, its enrichment providers and its AI agents. Enrichment is the step of adding further data to a company or contact record. Clay says these resources serve three jobs, all carried out within Claude. The first is researching target accounts, meaning the companies that a user wants to reach. The second is surfacing contact information, which the listing describes as verified and enriched. The third is drafting personalized outreach. The three jobs line up with the three phrases of the tagline.

To show what a request looks like, the listing offers this sentence: "Find VP-level finance leaders at Okta who joined in the last 6 months." It states that Clay will return the results directly in the chat, so the question and the answer stay in the same Claude conversation.